**`thinking`: one field, model-dependent effects**

The `thinking` field of a Claude API request configures thinking, Claude's reasoning before an answer. What each value does is determined by the model that receives the request. On some models thinking is off until the field is set, and a model that has only extended thinking, which is deprecated, rejects adaptive thinking with a 400 error:

```text
adaptive thinking is not supported on this model
```

Reading `capabilities.thinking.types` from the Models API shows which values a given model accepts.